**Welcome note for a new learning-systems engineer**

Hi Tomás,

You'll own our Claude Academy integration from next week, so here is the background.

Claude Academy, at academy.claude.com, is where Anthropic publishes its courses on using Claude. For each course that a colleague takes, there is a record for that one person in that one course. The record is called an enrollment, and its object type in the API is `academy_enrollment`. Someone who takes three courses therefore has three enrollments.

We read these records through the enrollments endpoint of the Admin API, because our learning management system has to display the courses that people completed. The same endpoint suits two other jobs: matching completed courses with our own list of teams or departments, and recognizing members who earn a badge. When a manager only wants to look at the organization's report, don't build anything. Point them to **Org reports** in Claude Academy, which needs no code.

We can use the endpoint because we are a Claude Enterprise organization and don't have HIPAA readiness enabled. Organizations that aren't on Claude Enterprise can't use it, and neither can Enterprise organizations with HIPAA readiness turned on.

Every call needs an Enterprise Admin API key with the `read:academy` scope. Three things to remember about that key:

- Our primary owner created it in claude.ai. The scope can't be attached to a key that already exists, so a replacement also means asking the primary owner for a new key.
- It reads only the organization in which it was created.
- Anyone holding it can see members' email addresses and course records, so it lives in our secrets manager.

Talk on Monday,
Ingrid